**Can the last few messages survive compaction untouched?**

*My users refer to exact wording from the past few turns. Does Claude API compaction paraphrase everything, or can I protect the newest messages?*

You can protect them with either beta kind of compaction, though the mechanics differ.

Compaction on demand, where your application requests the server-written summary, can keep recent turns word for word. The summary then covers only the older turns. This option is meant for your case, where the last few turns must reach Claude verbatim.

Compaction at a token threshold, where the API compacts once input tokens hit your trigger, gets there by pausing after compaction so that you can reinsert the recent turns. On models with preserved thinking, those reinserted turns don't keep their thinking.